# Timeline: Two Merges, Ninety Seconds Apart

A repository deploys Claude API agents with `ant apply` (`ant` CLI 1.30.0 or later) from a GitHub Actions job that runs on each push to `main`. The lockfile `claude-lock.json` maps each file to the resource it created.

**12:00:00.** A merge adds `agents/triage.md`. Run A starts.

**12:01:30.** A second merge edits `agents/reviewer.md`. Run B is queued because the job sets `concurrency: ant-apply`. The CLI wouldn't have held it back: `ant apply` stops a second run only when the user, machine and lockfile are all the same.

**12:02:00.** Run A has created the triage agent and reaches its last step:

```yaml
- name: Commit the lockfile
  if: always()
  run: |
    git diff --quiet claude-lock.json && exit 0
    git config user.name "github-actions[bot]"
    git config user.email "github-actions[bot]@users.noreply.github.com"
    git commit -am "Update claude-lock.json [skip ci]"
    git pull --rebase
    git push
```

`main` advanced at 12:01:30, so a plain push would be rejected. `git pull --rebase` puts the lockfile commit on top of the second merge. Had the apply failed halfway, `if: always()` would still run this step, because a partial apply records what it created.

**12:02:05.** The lockfile commit lands. No new run starts, since the push trigger has `paths-ignore: [claude-lock.json]`.

**12:02:10.** Run B begins. Its `actions/checkout@v5` step sets `ref: main`, so it fetches the tip of the branch, including run A's lockfile commit. It sees the triage agent as already managed and updates the reviewer.

If run A's lockfile had never reached `main`, run B would have created the triage agent a second time, and the same goes for any new scheduled deployment. If run A had also updated an existing resource, run B would have refused to apply.